Okonkwo Mechanical is the made-up company in the worked example of the digest format reference for inbox-manager, a skill in Anthropic's Small Business plugin. The sample digest shows three items passed to other skills. A Ferguson invoice (#88214, USD 1,847) and a Sid Harvey statement (USD 612) go to the ap-processor skill. A web inquiry from an Alamo Heights homeowner goes to the speed-to-lead skill, where a first reply is drafted and waits on the owner's approval.